# Worked example: checking an MCP tunnel server certificate with OpenSSL 3

An administrator has issued `tls.crt` and `tls.key` from their own certificate authority (CA) for a Claude Enterprise MCP tunnel. One of the tunnel's routes has the hostname `docs.abc123.tunnel.anthropic.com`. Before deployment, the pair has to pass three checks.

The commands compare local files only, so they say nothing about whether the tunnel trusts the CA. The administrator added the CA months ago, not earlier in this task, so the confirmation can't be skipped: an Owner looks under **Certificates** on the tunnel's page and confirms that the CA's fingerprint is active. Had it never been added, the fix would be to add it. A revoked or expired CA would have to be replaced.

Next, in the directory holding `ca.crt`, `tls.crt` and `tls.key`, the administrator runs:

```bash
openssl verify -CAfile ca.crt -no-CApath -no-CAstore -x509_strict -purpose sslserver \
  -auth_level 2 -verify_hostname docs.abc123.tunnel.anthropic.com tls.crt
openssl x509 -in tls.crt -noout -ext subjectAltName
[ "$(openssl x509 -in tls.crt -noout -pubkey)" = "$(openssl pkey -in tls.key -pubout)" ] && echo "key matches"
```

For your own tunnel, put one of your routes' hostnames after `-verify_hostname`.

| Check | Required result |
|---|---|
| Trust | The first command prints `tls.crt: OK`. |
| Hostnames | The second lists every route's hostname, or the tunnel domain's wildcard, as a `DNS:` entry. |
| Key | The third prints `key matches` and doesn't ask for a passphrase. |

Suppose trust and key succeed, but a second route's hostname is absent from the `DNS:` entries and there is no wildcard. The certificate fails, since all three results are required. The administrator compares the CA certificate and the server certificate with the certificate requirements, then issues a server certificate that passes.